**No more copying output between windows**

Rosa keeps a second terminal next to Claude Code. She runs `git status` there, copies the result and pastes it into her prompt so that Claude can see it.

Shell mode in Claude Code removes that round trip. Prefixing input with `!` runs the shell command directly, and Claude does not have to interpret or approve it:

```bash
! git status
! npm test
```

Claude Code shows progress and output in real time, then adds the command and its output to the conversation context. If a command runs long, `Ctrl+B` moves it to the background, as it does for other Bash commands.

One caution applies if Rosa has sandboxing turned on: in most sessions, commands typed in shell mode run outside the sandbox.